A 400 error is a possible result of swapping in `claude-opus-5-6` and changing nothing else, even for Messages API requests that work on the model you use now. Run the migrated code away from live users first. For Claude Opus 5.6 the order is fixed regardless of which Opus or Sonnet model you're leaving: test in a development environment, then switch production traffic.